Python applications reaching Claude through Google Cloud with Anthropic's SDK moved onto the v1 endpoints as of 2026-10-20, and an organization endpoint was added for Google Cloud on that date as well. The anthropic-sdk-python release carrying this Google Cloud update was version 1.16.0, published the same day as 1.17.0.